# Review comments on a team rollout plan for Claude Code in the cloud

An engineer drafted a plan for adopting Claude Code cloud sessions, meaning Claude Code sessions that run on cloud infrastructure. The organization is on an Enterprise plan, where users need a seat that includes Claude Code. The reviewer left four comments.

> **Draft:** "Sessions will run in our self-hosted environment, so our GitLab repositories need no further checks."

**Comment:** This needs a check first. For a repository on a git host other than GitHub, a self-hosted environment is subject to the requirements for starting a session with the `--environment` flag. Please add a step that verifies we meet them.

> **Draft:** "Each developer will explain network rules and variables to Claude in their first message."

**Comment:** A prompt is the wrong place for this. Network access, environment variables, and setup scripts are configured in the cloud environment, the saved configuration that every cloud session runs in.

> **Draft:** "For risky changes, we will ask a normal session to look over the code carefully."

**Comment:** Consider Ultrareview here. It is the Claude Code feature for deep code review, it uses multiple agents, and it runs in a cloud sandbox.

> **Draft:** "Anyone who wants Claude in Slack can set it up on their own."

**Comment:** The feature to name is Claude Tag. It provides an @Claude in Slack that is managed by the organization, so the plan should treat it as an organization-level item. Claude Tag runs on the same cloud infrastructure as Claude Code cloud sessions.